**Fetching a single local session by its ID**

When you already hold the identifier of one local session (a session that ran in Claude Code, Cowork or another covered product) and want only that record, the Claude Compliance API lets you request it directly. Place the identifier at the end of the URL path, where it fills the string parameter `local_session_id`, and send a GET request. The route that does this is the retrieve local session endpoint:

```
GET /v1/compliance/apps/sessions/local/{local_session_id}
```